**Empty lists, missing keys and null counters in a Claude stream**

An empty list overwrites what an accumulator held before, while a missing key leaves the previous value standing. A usage counter sent as `null` is handled like a missing key, so the earlier count survives. Presence is the test in each case: the accumulators in Anthropic's Claude SDKs, which build a message from a stream, follow this logic when they merge the fields of `message_delta`.